A mobile developer turned on progress comments for Claude's runs and then extended the workflow to fire when a pull request is closed. The run now ends in an error, and he wants to know which triggers are allowed.

The `track_progress` input of Claude Code Action v1.0, which adds tracking comments, works only with eight GitHub events. Four are pull request events: `opened` (new PR created), `synchronize` (PR updated with new commits), `ready_for_review` (draft PR marked as ready) and `reopened` (previously closed PR reopened). Four are issue events: `opened` (new issue created), `edited` (title or body modified), `labeled` (label added) and `assigned` (issue assigned to a user). The migration guide warns that using `track_progress: true` with an unsupported event causes an error. Closing a pull request is not on the list, so he should limit that workflow to the supported events.